Report depth is a line in the `## Plant context` block read by the `root-cause-capa` skill in Anthropic's Claude for Manufacturing plugin, and it records the plant's preference for how reports are laid out. Its value is `summary-first` or `full`, and an absent line means `full`. With `summary-first`, Claude puts a short summary above the full document, covering what was found, what it affects and what happens next. That setting moves nothing out and drops nothing, so every required field remains in the document below.